**Field reference: `latency_s` in a latency-focused eval of a Claude app**

When a team iterates on a Claude-powered app against a fixed eval to reduce latency, each row of `results.jsonl` carries a `latency_s` value.

**What goes in it.** The task's value on whichever wait was chosen as the metric. With time to finish, that is the seconds taken by the whole task. With a first-token metric, it is the value from the task's first call.

**What the eval runner scaffold omits.** Its `latency_s` excludes time spent waiting to retry, and it excludes failed attempts. If retries could account for part of the slow tail, log them separately.

**How to aggregate it.** The latency column in the report is a mean, so it cannot stand in for a percentile. Compute the chosen percentile from the rows yourself. This Python example assumes the team chose the 95th and uses the nearest-rank method:

```python
import json, math

def percentile(path, p):
    with open(path) as f:
        vals = sorted(json.loads(line)["latency_s"] for line in f if line.strip())
    return vals[max(0, math.ceil(p / 100 * len(vals)) - 1)]

print(percentile("results.jsonl", 95))
```

**When a difference counts.** A gap between two configurations has to clear the noise rules. The configurations are interleaved, the measuring client and path do not change, and both the configuration being kept and its comparison baseline get three full passes. If the outcome remains ambiguous, it is reported as "can't tell".